**Q: I'm building a small dashboard in Rust and I see both `usage_report()` and `user_usage_report()` under organization analytics. Are they two names for the same thing?**

No, the Anthropic Rust SDK treats them as two separate beta resources under `client.beta().organization().analytics()`. Each has a single method, `list`, and each has its own params type, endpoint and return type.

- `usage_report().list(UsageReportListParams)` sends `GET /v1/organizations/analytics/usage_report` and returns `Page<BetaAnalyticsUsageReportTimeBucket>`.
- `user_usage_report().list(UserUsageReportListParams)` sends `GET /v1/organizations/analytics/user_usage_report` and returns `Page<BetaAnalyticsUsageUsersItem>`.

Those are the types you get by awaiting each call. Because the item types differ, dashboard code written for `BetaAnalyticsUsageReportTimeBucket` values handles the first report, and the second report needs code for `BetaAnalyticsUsageUsersItem` values.